# Timeline: instrumenting a waiting-room rejoin in the Zoom Video SDK for web

A custom waiting-room flow on the Zoom Video SDK for web moves a customer from a waiting session into a main session. This timeline arranges advice from the troubleshooting guide in the Zoom plugin for Claude (anthropics/knowledge-work-plugins) along that path.

**Setup.** Turn on SDK logging with `client.getLoggerClient({ level: 'debug' })`. Bind event listeners once, and make their logic depend on the current session mode, waiting or main.

**In the waiting session.** Log payloads through `client.on()` for `connection-change`, `user-added`, `user-removed` and `peer-video-state-change` to confirm that events are arriving.

**During the switch.** Watch the error types. `IMPROPER_MEETING_STATE` means the client is not in a meeting, and its common cause is a call at the wrong lifecycle stage.

**On joining the main session.** Immediately render from `getAllUser()`, the client method that lists participants. An `INVALID_PARAMETERS` error means wrong parameters, with a bad user ID as a typical example.

**Just after the join.** Keep a short retry/poll window open, because a stream can become available late. The guide calls for both this window and the immediate render pass.

**For the rest of the session.** Handle `peer-video-state-change`, `user-added` and `user-updated`. The last of these belongs to the fix pattern for missing remote video, although it is absent from the four-event logging list above. Should `OPERATION_LOCKED` appear, the property is locked, commonly because the feature is disabled.